**Investment bankers on Crunched with Claude Opus 4.5: they ran more scenarios, right?**

Yes. Anthropic's case study on Crunched, an AI Excel analyst that serves investment banking, private equity, management consulting and investment firms, reported that investment bankers ran additional scenarios that strengthened their client recommendations. This was with Crunched running on Claude Opus 4.5. The case study lists the extra scenarios as an example of economically useful work that had been cost-prohibitive before: analysis that dealmakers considered valuable but that stayed too expensive given time and capacity constraints. It gives no figure for how many more scenarios the bankers ran.